Crew members on a cruise line ask a Claude-based assistant about muster drills, cabin turnover and shore excursions. Since the last batch of procedures went in, the assistant sometimes answers an excursion question without using the excursion procedure at all.

Those procedures are Agent Skills, and the symptom matches reduced recall accuracy. Each loaded Skill contributes metadata, its name and description, and that metadata competes for attention in the system prompt. With too many Skills active, Claude might fail to select the right one or miss a relevant one entirely.

The general guideline is to limit how many Skills load simultaneously and to find the limit by measurement. The team runs its evaluation suite as it adds Skills, watches recall accuracy, and stops adding when performance degrades. Separately, a Claude API request supports at most 20 Skills.